Waiting on your answer does not protect a script in one case of Claude Managed Agents (beta) with async tools. The server ends every open script on the thread's next run, including those that wait on you. This follows when an error from outside a model request, reported as a `session.error` event with a `retry_status` of type `exhausted`, came while the thread was starting to run again, and the thread then went idle with scripts open and the reason `retries_exhausted`.